**Where the workspace ID goes when removing a vault on Google Cloud**

On Google Cloud (Anthropic managed), the workspace ID for a vault deletion is written into the URL, after `/workspaces/` and before `/invoke/v1/vaults/`:

```
DELETE https://claude.googleapis.com/v1/projects/$ANTHROPIC_GOOGLE_CLOUD_PROJECT/locations/global/workspaces/$ANTHROPIC_GOOGLE_CLOUD_WORKSPACE_ID/invoke/v1/vaults/$VAULT_ID
anthropic-version: 2026-10-21
anthropic-beta: managed-agents-2026-04-01
```

The project comes earlier in the path, the location segment is `global`, and the vault ID closes the URL. Those two headers accompany the request. This is the Google Cloud form of the beta Delete a Vault endpoint.